Sixty words is the most that a follow-up email should contain when Claude drafts outreach for a small business owner. The other limits are higher: 100 words after a meeting, 120 words for a cold first touch, and 150 words for a warm or referral message. These four ceilings appear in the length table of the Slop Test, a reference file of the outreach-composer skill in Anthropic's small-business plugin.